# Briefing: the `breaking-changes` CI job in anthropics/terraform-provider-anthropic

**What it does.** The job, implemented in `tools/tfcompat`, has Terraform validate, plan and plan to destroy the same configurations and state twice: with a provider built from the base branch and with one built from the pull request's head. It fails on anything the head treats worse. The repository's REVIEW.md still wants reviewers to report a break that the job should also catch.

**Where it is blind.** REVIEW.md sends most review effort here:

- API interactions: `Configure`, `Create`, `Read`, `Update`, `Delete` and `ImportState`, including the models' `json` tags and marshalling
- value rules whose limits never show in an error message (regular expressions, custom validators, semantic equality)
- `RequiresReplaceIf` and `ModifyPlan` conditions that depend on particular values or on one field changing alone
- the contents of files the provider reads
- state upgraders, import parsing, sensitivity and version gates

**How it treats the allowed cases.** REVIEW.md tolerates an error moved from apply to plan and a break that comes with a state migration, each under conditions. The job knows neither case and has no allowlist, so it is often red on them. A red run is not necessarily a break, and a green run does not establish the conditions.

| Situation | Job output | Reason |
|---|---|---|
| Moved error | `rejected` | It never applies, so it cannot see the base's apply fail |
| Missing upgrader | `rejected` at the `live` stage, with an error about reading or upgrading state | It plans the base's state under the head |
| Changed type, shape or name | Reported however good the migration is | The head receives the base's configurations |

**What reviewers do.** Each finding is matched to the declared change by resource type and path, and leftovers are reported. What the pull request shows, not the job, is the evidence that a migration works.